**Q: Tunnel's up. Now what address do I give Claude, the private IP of my MCP server?**

Use the server's tunnel hostname instead. With MCP tunnels on Claude Platform (research preview), every Model Context Protocol (MCP) server you expose is given a hostname beneath your tunnel domain. A documentation server might be:

```
docs.<your-tunnel-domain>
```

There are two ways to put that hostname to use. For Claude Managed Agents, attach it to an agent in the Claude Console. For the Messages API, pass it through the MCP connector. The tunnel's proxy routes on the hostname to reach the matching server in your network.